**Last week I subscribed to Anthropic managed Claude in Marketplace, closed the tab, and now I can't find the page I landed on. How do I get back?**

You're looking for the Claude page in the Google Cloud console. Open https://console.cloud.google.com/agent-platform/claude-platform, select your project, and then select **Anthropic managed**.

The first time, you most likely arrived through the subscription flow. It starts in Google Cloud Marketplace at the **Claude Models on Google Cloud (Anthropic managed)** listing, where you click **Subscribe** and complete the purchase. After that, you return to the listing and click **Manage on Console**, which opens the same Claude page. The direct address saves you the trip through Marketplace on later visits, so it's worth a bookmark.